# Interview practice: explaining dynamic workflows in Claude Managed Agents

Each prompt below comes with the points that a strong answer covers. The feature is in beta, with the header `managed-agents-2026-04-01`.

**"Separate these three terms: dynamic workflows, workflow, workflow run."**
The first is the feature, the second is the program, and the third is one execution. Dynamic workflows lets an agent write workflows and start runs. A workflow runs many agents and combines what they return.

**"Who authors the workflow?"**
The author is the agent on the primary thread, the one that the session runs. The developer's part is to describe the work. A good answer adds why this matters: the agent can accept a task beyond the size of one conversation, such as reviewing hundreds of documents.

**"An agent in the run finishes. Who sees its result?"**
The result goes to the workflow program. It does not go to the session's agent, so the program moves ahead by itself, selecting the next agents and writing their prompts.

**"Must every agent in a run be declared in advance?"**
No. Predefined agents are the ones you list in `predefined_agents`, and the program can define inline agents of its own. Both kinds work in their own session threads on prompts from the program.

**"How long does the session's transcript last?"**
It persists until you delete it, because sessions are stateful resources. The feature is not eligible for zero data retention (ZDR), except for self-hosted Managed Agents under Legacy ZDR.